Getting tracked files back to their original state is what most Claude Agent SDK apps want from file checkpointing, and one saved value covers it. Rewinding to an in-between state instead calls for keeping multiple checkpoint UUIDs and choosing among them. For the common case of undoing everything tracked, the value to save is `message.uuid` from the first user message in the response stream.